**Questions and answers on the privco-mcp-search skill**

*Where does privco-mcp-search come from?*
It ships inside PrivCo Data, a plugin listed in the Claude marketplace that provides PrivCo private-company intelligence. The plugin combines 17 MCP tools with this skill. MCP stands for Model Context Protocol, the standard by which Claude calls external tools, and a skill is a set of instructions that guides Claude through a kind of task.

*What is the skill for?*
Its role is to teach Claude two things about the PrivCo tools: their filter semantics and their workflows. Filter semantics are the rules for what a search filter means and what form of value it expects.

*Which tools does it apply to?*
The skill concerns the PrivCo MCP tools, whose names match the pattern `mcp__privco-data-mcp__*`. It tells Claude how to use them correctly when a query is about companies, people or funding.

*Which filter details does it address?*
The skill's description calls these semantics "non-obvious." Among the points it covers are the following:

- States are given by their full name.
- Industry and keyword differ from each other, and the skill covers that difference.
- Sorting uses an enum, which is a fixed set of allowed values.

These three items are part of the skill's coverage and not a complete inventory of it.